A score of 80 on a confidence scale running from 0 to 100 is the default threshold that separates findings posted on a pull request from those held back. Every potential issue is scored, and the high-confidence ones alone become comments. The plugin that filters this way is Code Review, whose listing in the claude.com marketplace claims that the approach dramatically cuts false positives and noise in reviews.